Devon, a data analyst, has login details for two remote computers. One is a server that he set up and runs himself. The other was lent by an acquaintance, and he knows little about it. He wants Claude Code to help with scripts from the Claude Desktop app and asks himself which computer is a sensible place to let it work.

Anthropic's guidance on SSH sessions applies here. An SSH session, started from Claude Desktop's Code tab, runs Claude Code on a remote machine that the user manages. Claude Code signs in and runs commands on that machine as the user, and for this reason SSH sessions are meant for machines the user trusts.

On either computer, the sign-in and commands would happen as Devon. His own server fits the intended use, while the unfamiliar borrowed computer does not.